**I just want leads. Can grow-pipeline skip the market research and go straight to the list?**

The skill tells Claude not to do that. In Anthropic's small-business plugin, grow-pipeline begins with a market read, which is web research on your competitors and market, before it builds the prospect list. Its instructions say not to skip that step to reach the list faster, because the market read is what makes the reason attached to each prospect row specific instead of generic. The step is kept short, scoped to what informs targeting, and if nothing material has changed Claude is told to say so in three lines and move on.